Across seven software development activities, the share of organizations reporting time gains from AI coding agents ranged only from 52% to 59%. Codebase navigation sat at the bottom with 52%. Debugging and bug fixing tied with refactoring and modernization at 54%, and planning and ideation reached 58%. Three activities shared the top at 59%: generating code, reviewing and testing it, and research and documentation. These rates were reported in Anthropic's 2026 State of AI Agents Report.